Sharing an endpoint family does not mean sharing a release status in the Compliance API for Claude Enterprise. Among local sessions, those from Claude Science, Claude in Chrome and the Google Docs, Sheets and Slides add-ins are in beta, while Cowork, Claude Code and Claude for Microsoft 365 are stable. Among remote sessions, Claude Tag and the new projects experience are in beta and Cowork is stable. This stable-or-beta status is the product's session coverage.